**The `note_result` pre-pass over history**

`note_result(event)` adds a call's ID to the `closed` set when the event is a tool result. The Python reference client for Claude Managed Agents with async tools applies it to the full session history on every connection, before any event reaches `handle`, the function that confirms or runs calls:

```python
for event in history:
    note_result(event)
if any(handle(event) for event in itertools.chain(history, stream)):
    return
```

`handle` acts on a tool-use event only when `event.id not in closed`. An old call that already has a result is thus skipped, with no confirmation sent and no tool started.